`BetaWebhookUserProfileProgramStatusUpdatedEventData` is the Claude API's beta webhook data object for an update to a user profile's program status. Its `type` is `"user_profile.program_status_updated"`. The `user_profile_id` field gives the ID of the user profile that triggered the event, and the object also has `organization_id` and the deprecated `id`. There is no `workspace_id` on this type.

```text
type: "user_profile.program_status_updated"
organization_id: string
user_profile_id: string
id: string
```